`plan` is the Claude Code permission mode meant for exploring a codebase before anything gets changed. Pass it as a flag at launch:

```bash
claude --permission-mode plan
```

No isolation is required for this setup. Without asking you, Claude can perform reads in plan mode, along with commands that the auto mode classifier (a model that reviews actions) reviews and approves.